A live code-review tool streams agent activity to the browser from two self-hosted Claude Managed Agents servers that share a PostgreSQL database. The developer wonders how far a viewer connected to one server lags when the other server records an event.

`store.event_poll_interval` bounds that wait. Each server asks the database, at this interval, for the latest events in the sessions that its own clients are streaming. An event recorded by another server waits at most about one interval before reaching the stream, and the default is `25ms`. To change it in the YAML settings file:

```yaml
store:
  event_poll_interval: 50ms
```

That value means less frequent queries and a wait of up to about 50 ms. The setting applies only with `store.backend: postgres`, and its variable is `CMA_STORE__EVENT_POLL_INTERVAL`.